**Q: Why does the computer-use-best-practices repo spell out its own `computer` tool instead of just using the one Anthropic defines?**

Because it is a reference implementation, meant to be read and modified. By default the computer-use-best-practices demo in anthropics/claude-quickstarts defines every tool explicitly. The `computer` tool's name, description and JSON schema all live in `computer_use/tools/computer.py`, so a developer can read and edit exactly what the model sees with no server-side defaults in the way. The cost is safety classifier coverage. According to the README, the API runs its computer-use-specific safety classifiers only when a request declares the Anthropic-defined computer tool, so the explicit default goes without them. Setting `cfg.use_hosted_computer_tool = True` switches the `computer` declaration to the hosted one.